**Default effort and thinking mode across current Claude models**

*If I switch models on the Claude API and never set effort, do I get the same level each time?*

Not on all of them. The effort parameter steers adaptive thinking, the mode in which the model decides how much to think. On the Claude API it defaults to `high` for Claude Fable 5.2, and to `medium` for Claude Opus 5.6, Claude Sonnet 5.6, and Claude Haiku 5.5. Moving from Claude Sonnet 5.6 to Claude Fable 5.2 with effort unset therefore changes the level from `medium` to `high`.

The thinking mode has one difference too. Claude Fable 5.2, Claude Opus 5.6, and Claude Sonnet 5.6 are listed as adaptive (always on). Claude Haiku 5.5 is listed as adaptive, without the "always on" label.